A command-line PHP script grades practice essays for a test-prep company, and its author wants it to print one short word for the kind of failure whenever a Claude API request errors, so the person at the terminal knows what happened.

The Anthropic PHP SDK pattern wraps the request in `try`, catches `APIStatusException` by its full name in `Anthropic\Core\Exceptions`, and reads the error type's value:

```php
try {
    $client->messages->create(...);
} catch (\Anthropic\Core\Exceptions\APIStatusException $e) {
    echo $e->type?->value;
}
```

The output is a string such as `rate_limit_error` or `overloaded_error`. That string sits on `->value`, one step past `->type`. Between them is PHP's nullsafe operator `?->`, which makes the expression evaluate to null if `type` is null, so the catch block raises no error of its own in that case.